**I blocked a host in my Claude Tag Bundle, yet Claude opened a page on it anyway. Did I forget to list ports or paths?**

Missing fields aren't the cause. A block domain entry created with hosts alone, as in this Python SDK call, matches every port, method, and path by default:

```python
client = anthropic.Anthropic()

domain = client.beta.organization.claude_tag.bundles.domains.create(
    "capp_011CZkZjLP1cWxj5EtMmdgbq",
    match={"hosts": ["uploads.example.com"]},
    action={"type": "block"},
)
```

A block entry doesn't stop every way of reaching a host, though, and opening a page with Claude's fetch tool is one such way. Before relying on a block, check which requests domain entries don't cover. A channel's Bundle can also allow what its workspace's Bundle blocks. The Claude Tag API is in beta, for Claude Enterprise organizations only.